**Q: Hi all! Our teams schedule things in both Cowork and Claude Code, and my Compliance API export seems lopsided: plenty of Cowork runs, hardly any from Claude Code. Did I break something?**

Probably not, as that matches how coverage works. The Compliance API's remote session list, available to Claude Enterprise organizations, returns cloud runs of Cowork scheduled tasks, including tasks created in the unified Claude experience. It leaves out most runs of Claude Code cloud scheduled tasks. The few you do see may fall under the exception: the list can return a Claude Code run that belongs to a project in the new projects experience. Treat the export as covering Cowork scheduled runs in the cloud, and don't read it as a full record of Claude Code scheduled runs.